**Q: Is there a separate Anthropic Terraform provider for each cloud? I searched for an AWS edition and came up empty.**

You won't need one. The official `anthropics/anthropic` provider, which is in beta, picks its cloud target through the `platform` argument in the provider block:

| Offering | Setting |
|---|---|
| Claude Platform on AWS | `platform = "aws"` |
| Claude Models on Google Cloud (Anthropic managed) | `platform = "google_cloud"` |
| Claude Managed Agents on Amazon Bedrock | `platform = "bedrock"` |

Two of these run on Amazon infrastructure and are easy to mix up: `"aws"` means Claude Platform on AWS, while `"bedrock"` means Claude Managed Agents on Amazon Bedrock. Each value also comes with its own companion arguments. For example, `"aws"` and `"bedrock"` both take `aws_region` and `aws_account_id`, and `"google_cloud"` takes `google_cloud_project`.